**`created_at`, `archived_at` and `updated_at` in `anthropic_beta_bedrock_memory_store`**

`created_at`, `archived_at` and `updated_at` are the time attributes of the `anthropic_beta_bedrock_memory_store` data source in the Anthropic Terraform provider (public beta). They describe a memory store, a named container for agent memories on Amazon Bedrock. `created_at` is when the store was created. `archived_at` is when it was archived and is null if it hasn't been. `updated_at` is when it was last changed; archiving the store sets it too, the first time only.

```
created_at  (String)
archived_at (String)
updated_at  (String)
```